**Keeping downloads out of cluster jobs**

So that no job has to download anything, model weights are baked into the container image when it is built, next to the design tools themselves and the utilities `bash` and `tar`. The person who administers the compute does this build and makes the result pullable from the run's namespace. What went in, and the way each tool is invoked there, is then noted in `TOOLS.md`. These are the image requirements for Route B on Kubernetes in Binder Gauntlet (anthropics/life-sciences), whose guide lists the tools in section 4.